**Can I give Claude Code personal instructions without forcing them on my whole team?**

*I thought there was one CLAUDE.md per repo and everybody had to share it.*

There isn't just one. Claude Code supports multiple CLAUDE.md files (the project notes it includes as context in conversations), each with its own scope:

- **Project**: shared between all engineers working on the project.
- **Local**: your personal notes, which aren't checked into git.
- **User**: applied across all of your projects.

For preferences that concern only you on this repository, use the Local file, since it stays out of git. Conventions the whole team should follow belong in the Project file. Anything you want Claude to know no matter which project you open goes in the User file.